An engineering director finds Claude Approvals switched on for her whole Claude organization, and every admin denies having done it. The Claude Compliance API (`GET /v1/compliance/activities`) records the on or off change as `claude_code_approvals_org_settings_updated`, and the activity's actor, the party that performed it, explains where the change came from.

A person as actor means that this person set the value in the organization's settings. A `system_actor` means that a policy file in one of the organization's repositories turned Claude Approvals on. An `anthropic_actor` means that Anthropic staff turned it off.

The `system_actor` and `anthropic_actor` cases happen only where the organization had no saved value. If the director sees `system_actor`, her admins are right, and she should look for a policy file in the repositories.